An organization that wants to build its own dashboard of Claude Code activity, or analyze how productive its developers are with Claude Code, needs programmatic access to usage figures. Those figures, rolled up per day, come from `https://api.anthropic.com/v1/organizations/usage_report/claude_code`. That endpoint is the Claude Code Analytics API, which is also known as the Claude Code Analytics Admin API.